Terraform outputs are the bridge between the Anthropic Terraform provider (`anthropics/anthropic`) and a Managed Agents session. Sessions aren't resources in this provider, so you don't declare one in a configuration. You output the values that a session needs, at minimum the agent's `id` and the `environment_id`, and pass them to the SDK's method for creating a session.